**Giving Claude a sample tool input from Go**

Suppose a `lookup_order` tool accepts an `order_id`, and you want the tool definition to include a sample value such as `A-1001`. In the Anthropic Go SDK, write the sample as a `map[string]any`, collect the samples in a slice, and assign that `[]map[string]any` to the non-beta `ToolParam` field called `InputExamples`.

```go
{OfTool: &anthropic.ToolParam{
    Name:          "lookup_order",
    InputSchema:   anthropic.ToolInputSchemaParam{Properties: map[string]any{"order_id": map[string]any{"type": "string"}}, Required: []string{"order_id"}},
    InputExamples: []map[string]any{{"order_id": "A-1001"}},
}},
```